**Model calls with no matching log record**

A data engineer reconciling telemetry from long PowerPoint sessions finds a step in the traces where the conversation's context was condensed, but no log line for the model call behind it. She opens a bug against her ingestion pipeline.

The pipeline is working. At an OpenTelemetry collector delivered by an administrator-managed settings document, such as the one Claude for Government delivers, the Claude for M365 add-in yields no log record for auxiliary model calls, the ones it makes for itself. Examples are context compaction, the short progress headline shown while Claude works, and connection checks.

Counting `office_agent.api_request` records therefore leaves these calls out. To see compaction, she can read the `agent.compaction` span, which arrives only while the administrator has traces turned on.